An organization for Claude Models on Google Cloud (Anthropic managed) is independent of any existing Anthropic organization you are moving from. Both can serve traffic in parallel, which lets you move workloads gradually and cut over on your own schedule. The existing organization keeps its current billing. Check the rate limits for Claude Models on Google Cloud (Anthropic managed) before you shift production traffic to it.